**`CLAUDE_CODE_DISABLE_NONESSENTIAL_TRAFFIC` and the Datadog hosts**

`CLAUDE_CODE_DISABLE_NONESSENTIAL_TRAFFIC` is a Claude Code environment variable that, when set, disables traffic to both Datadog intake hosts: `http-intake.logs.us5.datadoghq.com` and `browser-intake-us5-datadoghq.com`. Those two hosts carry nothing except optional operational telemetry. Claude Code sessions on third-party providers don't send to either host in the first place. That remains true even when a platform sets `CLAUDE_CODE_PROVIDER_MANAGED_BY_HOST` and telemetry metrics are on by default.